**Refresh token replacement in sign-in with Claude**

The `refresh_token` in a refresh response replaces the one that the app sent. In signing in with Claude, a beta service on Claude Platform, this happens on every refresh, and the old token stops working with no grace period. Two rules go with this. Send one refresh at a time. Once a response has replaced a `refresh_token`, don't send the old one again, because doing so might also end the app's newest tokens.